**Finding out why a bucket did not pass verification**

When an end customer's Cloud Storage bucket fails a check for Claude on Google Cloud's Agent Platform, the explanation and any available fix arrive as text in the Claude API. The text states the failure, and it says what to change only in cases that the end customer can fix. It is the `message` field, which sits beside `check` (which check failed) and `role` (an account's kind of access, when relevant). Together these three fields make up a `BetaGoogleManagedStorageFailedCheck`, part of the beta `BetaGoogleManagedDataControls` object of a user profile.